**Q: I clicked a button in the TRES recon gaps dashboard and pasted the text into Claude. Will it ask me to confirm again before changing anything?**

No. The `tres-recon-gaps` skill, part of the TRES Finance plugin for Claude Code, treats the pasted prompt as your decision. Its HTML dashboard lists reconciliation gaps (differences between the ledger balance and the on-chain balance), and each row has Plug and Auto-fill buttons that copy a ready-to-paste prompt to the clipboard. The dashboard makes no HTTP requests itself. When that prompt arrives in the Claude chat, the skill tells Claude to run the matching GraphQL mutation immediately, with no further confirmation, because the user already chose the action in the dashboard.